To see what the group responsible for Model Context Protocol (MCP) transport bindings is working on right now, a contributor opens the `modelcontextprotocol/transports-wg` repository on GitHub. There the contributor reads the pull requests that are still open and browses the `roadmaps/` directory. These two locations show the active work items of the MCP Transports Working Group.